Green checkmarks began appearing too early in a football scouting tool. A coach would open the detail view for the agent analyzing a striker, and it read "done" before any analysis had started.

The code marked a helper finished on every `agent.thread_message_received` event. In Claude Managed Agents (beta), the direction of a cross-thread message is relative to the thread whose stream carries it. One delegated task therefore shows up under two names:

| Stream | Event for the same task |
|---|---|
| Primary (session) stream | `agent.thread_message_sent` |
| The child's own stream | `agent.thread_message_received` |

The detail view reads the child's stream, where that event was the assignment arriving. Treating `_received` as "a subagent finished" is wrong there. The handler has to know which stream it is reading. When draining a child stream, it should break on `session.thread_status_idle` and check `stop_reason`.